**Q: We bought Claude Enterprise on AWS Marketplace. That's Claude Platform on AWS, isn't it? And how do accounts straight from Anthropic fit in?**

They are distinct products. Claude Enterprise procured through AWS Marketplace is a plan for claude.ai, the Claude chat product, and you manage it at claude.ai. It isn't an API platform, and its account and migration behavior differ from those of Claude Platform on AWS.

Claude Platform on AWS is the Claude API platform billed through AWS Marketplace, managed in the Claude Console and the AWS Console.

Direct Anthropic accounts are a separate offering again: the first-party Claude API and claude.ai plans, billed by Anthropic and managed in the Claude Console and at claude.ai.